**I assumed a merged `multiagent_20261001` update would append to my agent's `predefined_agents` list. I sent one new agent and the old ones vanished. Bug?**

That is the expected behavior in the Claude Managed Agents beta. When an agent's stored `multiagent` block and the update both use `multiagent_20261001`, settings are merged, but a `predefined_agents` list (the agents named under `subagents` or `workflows`) is swapped out entirely for the one you send. Include every agent you want to keep.

A second case also replaces instead of merging: sending a setting with a new `type`, such as `{"type": "disabled"}`. The new setting takes the place of the stored one, and any fields it leaves out fall back to their defaults, not to the values you had stored before.